A newly created campaign begins in a paused state, and a change to the ad account is shown as a preview first. These two behaviors are stated in the Claude marketplace listing for a plugin that builds campaigns, ad sets and ads on a connected Meta ad account and also manages budgets, audiences and creatives from Claude. That plugin is Meta Ads by OG: Facebook & Instagram Ads.